**Will a follow-up question wipe the earlier reasoning?**

A coding helper on the Claude API has run several tools with thinking enabled, and the user now types another question. On some models, that text invalidates the prompt cache and every previous thinking block is removed from context. On others, the reasoning stays and the cache remains valid. The second group preserves thinking blocks by default and consists of Claude Opus 4.5 and later Opus models, Claude Sonnet 4.6 and later Sonnet models, Claude Haiku 5.5, and the entire Claude Fable and Claude Mythos families.